**We repointed our alias `acme-claude-sonnet-4-6` at Claude Sonnet 5. Can I keep the name and just set `behavesAs` to `claude-sonnet-5`?**

No, use a different ID. In Claude Desktop on third-party (3P), `behavesAs` on an `inferenceModels` entry names the Claude model behind an ID, but it doesn't override a version written in the ID. Whatever `behavesAs` says, sessions treat both `acme-claude-sonnet-4-6` and `acme-claude-sonnet-4.6` as Claude Sonnet 4.6. (Before Claude Desktop 4.16336.0, the dotted form is treated as Claude Sonnet 4.)

When an ID contains a Claude model version, set `behavesAs` to that same model. When it routes to a different model, use an ID without a version:

```json
{ "name": "acme-claude-sonnet", "behavesAs": "claude-sonnet-5" }
```